Tomás, a site reliability engineer with admin rights, added his vendor's hostname to the allowed list yesterday. Claude still tells the on-call Slack channel that the host is blocked, and he is about to delete the entry and retype it.

Before anything else, Tomás should ask Claude in the thread how it tried to reach the host. That is the first check in Claude Tag (Claude in Slack) when a host has a domain entry, an allowlisted hostname, and stays blocked. Domain entries apply to requests that go through Agent Proxy, the proxy at the sandbox's network boundary. In an Anthropic-hosted environment, pages Claude opens with its built-in fetch tool follow the environment's network access setting instead. If Claude answers that it used the fetch tool, retyping the entry changes nothing, and the channel needs an environment that allows the host.